An Owner of a Claude Team plan who lacks the Owner, Admin, or Billing role in a Claude Console organization can't link that organization to the plan. The reverse also fails: a Console role is not enough unless the person is a Team Primary Owner or Owner, or the subscriber of a Max or Ultra plan. Both requirements have to be met to claim the plan's monthly API credits.